`schedule.cron.expression`, the cron string of an `anthropic_beta_deployment` in the Anthropic Terraform provider, accepts 5-field POSIX cron and does not support extended cron syntax. That rules out a seconds field, a year field, and the special characters L, W, # and ?. Predefined shortcuts such as @daily are not supported either. A supported expression spells out minute, hour, day-of-month, month and day-of-week, as this weekday 9am schedule does:

```terraform
expression = "0 9 * * 1-5"
```